# Decision guide: will this Claude work be reported under a project's tags?

Eligible Claude Enterprise organizations can label projects, chats, and sessions with their own codes (WBS codes, charge codes, client-matter numbers) and see most spend by tag in organization settings or through the API. Whether a piece of work counts toward a project depends on where it happens.

**Is it a chat in a project, or the unified chat and Cowork experience in a project?** Spend is reported by project.

**Is it a Cowork task on your computer?** Spend is reported by project once you update to Claude Desktop 3.6556.1 or later and pick one project for the task.

**Is it in the new version of projects (beta)?** Reporting works, with limits.

**Is it Claude Code in a terminal or on desktop?** Spend is reported only after you set the project for Claude Code. This requires Claude Code 2.1.305 or later (2.1.318 for the new version of projects), or Claude Desktop 3.6556.1 or later.

**Is it on one of these surfaces?** Project tags don't apply:

- Claude Code on the web, except in projects on the new version
- Claude for Office, Claude in Chrome, and Claude Design
- Claude in Slack and Microsoft Teams
- Claude Meetings, Artifacts, and voice mode
- The Claude API and the Claude Console
- Claude Code through Amazon Bedrock, Google Cloud Vertex AI, a gateway, or an API key

**Is the work outside any project?** It has no project tags to use, but on supported surfaces it can be tagged on the chat or session itself. Work inside a project uses the project's tags.